# Comparison: when a credential mistake surfaces in the C#, Go and Java SDKs

Anthropic's C# v12, Go v1 and Java v2 SDKs sent both an API key and an authentication token when a client had both, one header for each. The versions that use Claude API version `2026-10-21` (C# v13, Go v2 and Java v3) allow one credential per client. All three reject a second one, but at different moments.

| SDK | Credential sources | Result of supplying two | When you see it |
|---|---|---|---|
| C# v13 | `ApiKey`, `AuthToken`, `ClientOptions.Credentials` | `ArgumentException` | On setting the second |
| Java v3 | `apiKey`, `authToken`, `configurationProvider` | `IllegalStateException` naming them | At `build()` |
| Go v2 | `option.WithAPIKey`, `option.WithAuthToken`, `option.WithConfig`, `option.WithProfile`, `option.WithFederationTokenProvider` | Each request fails | At request time, since `anthropic.NewClient` returns no error |

The Java rule covers the `AnthropicOkHttpClient`, `AnthropicOkHttpClientAsync` and `AnthropicBackend` builders, where `null` or an empty `Optional` isn't a credential. C# disregards `null` too. That is how you swap the credential in `ClientOptions` you built yourself: set the old property to `null`, then set the new one.

C# has one late failure of its own. A v13 client that was given no credential searches the environment on first use. If `ANTHROPIC_PROFILE` names a profile that doesn't exist, the exception comes from the first request, and a `try` block around the constructor won't catch it. During that search, an `ANTHROPIC_API_KEY` or `ANTHROPIC_AUTH_TOKEN` with an empty value is treated as unset.

A startup check that only constructs a client therefore catches the C# and Java duplicates. It misses the Go duplicate and the missing C# profile, and both of those need a real request to show up.